**Where Claude Code added migration guidance for the 5.6 models**

Migration and prompting guidance for Opus 5.6 and Sonnet 5.6 arrived in Claude Code on December 21, 2026, as part of release 2.1.354. With it came an offer to install the `ant` CLI in one line, for users on macOS, Linux and WSL. Both were delivered through an update to the `/claude-api` skill.